The working folder in Claude Cowork holds the files for an intercompany reconciliation. The user drags in both entities' subledger exports, the foreign exchange (FX) rate sheet, the journal entry (JE) template and last month's reconciliation, then points Cowork at the folder. Cowork reads from it and writes the matched workbook and the JE draft back to it. An example is `FY26-Close / Intercompany / March`, containing `subledger-US-mar.xlsx`, `subledger-EMEA-mar.xlsx`, `fx-rates-mar-2026.xlsx` and `JE-template.xlsx`.